**Q: In the Cookbook's LlamaIndex router example, Claude also produces the vectors for the vector index, doesn't it?**

It doesn't. The Claude Cookbook RouterQueryEngine notebook (March 1, 2024) uses Claude Opus 5.5 as the LLM and pairs it with a separate HuggingFace model for embeddings, the numeric representations of text that a vector index stores. In Python:

```python
from llama_index.embeddings.huggingface import HuggingFaceEmbedding
embed_model = HuggingFaceEmbedding(model_name="BAAI/bge-base-en-v1.5")
```

The embedding model is `BAAI/bge-base-en-v1.5`, passed through the `model_name` argument. To make the import available, the notebook installs the `llama-index-embeddings-huggingface` package with pip.